Each regional office of a moving company runs its quote chatbot under its own Claude account. When a customer's move crosses regions, a developer wants to pass the whole saved conversation to the destination office, including the reasoning the model produced along the way.

On Claude Haiku 5.5 (`claude-haiku-5-5`), that reasoning is held in thinking blocks, and thinking blocks are tied to an account. A block works only in the account that produced it, or in an account linked to that one. A block generated under the northern office's account is therefore usable there and in linked accounts, and nowhere else.

Before building the handoff, the developer needs to establish whether the offices' accounts are linked. If they are separate and unlinked, the design cannot depend on one office reusing another office's Claude Haiku 5.5 thinking blocks.